# How to detect the end or failure of an async stream (Anthropic Java SDK)

Calling `createStreaming` on an asynchronous Anthropic Java SDK client yields an `AsyncStreamResponse`, from the package `com.anthropic.core.http`. The shortest way to consume it is a lambda that receives each chunk, meaning each `RawMessageStreamEvent` piece of Claude's response. Below, `client` is an `AnthropicClient` and `params` is a `MessageCreateParams`; `IO.println()` is JDK 25 syntax, replaced by `System.out.println()` on older JDKs.

```java
client.async().messages().createStreaming(params).subscribe(chunk -> IO.println(chunk));
```

That lambda sees chunks only. Two techniques add error and completion handling.

## Technique 1: a handler object

Give `subscribe()` an `AsyncStreamResponse.Handler` and override two methods. `onNext` receives each chunk, and `onComplete` receives an `Optional<Throwable>`. A present value reports a failed stream; an empty one reports that no chunks remain.

```java
client.async().messages().createStreaming(params).subscribe(new AsyncStreamResponse.Handler<>() {
    @Override
    public void onNext(RawMessageStreamEvent chunk) {
        IO.println(chunk);
    }

    @Override
    public void onComplete(Optional<Throwable> error) {
        if (error.isPresent()) {
            throw new RuntimeException(error.get());
        } else {
            IO.println("No more chunks!");
        }
    }
});
```

## Technique 2: a future

Keep the lambda, chain `onCompleteFuture()`, and inspect the outcome in `whenComplete`:

```java
client.async().messages().createStreaming(params)
    .subscribe(chunk -> IO.println(chunk))
    .onCompleteFuture()
    .whenComplete((unused, error) -> {
        if (error != null) {
            throw new RuntimeException(error);
        } else {
            IO.println("No more chunks!");
        }
    });
```

The failure check differs between the two. The handler tests `error.isPresent()` on an `Optional`, while the future callback tests `error != null`.